**I need to justify to my lead why we should pin custom Skill versions instead of using `"latest"`. What are the arguments?**

There are two. First, pinning a custom Agent Skill to a specific `skver_...` version ID means updates to the Skill never change your deployed behavior. Production keeps running the version you named.

Second, pinning helps prompt caching on the Claude API. Skills render into the system prompt, and with `"latest"`, publishing a new version can invalidate the cached prefix if that version changes the Skill's description. A pinned entry isn't exposed to that.

```python
container = {
    "skills": [
        {
            "type": "custom",
            "skill_id": "skill_01AbCdEfGhIjKlMnOpQrStUv",
            "version": "skver_01AbCdEfGhIjKlMnOpQrStUv",
        }
    ]
}
```

That Python value goes in the Messages request's `container` parameter.